"We already ship an HTTP library. Do we need another one?" asks a developer adding Claude to a PHP homework-help forum, where answers should appear gradually as they are produced.

The Anthropic PHP SDK does its HTTP through PSR-18, a PHP standard for HTTP clients, and automatically discovers whichever PSR-18 client is installed. If the forum's library implements PSR-18, the SDK finds it. Gradual answers add a condition, because streaming requires a client that returns the response body incrementally. A client that buffers the body delivers every event at once when the response completes.

Guzzle is recommended for this reason. When Guzzle is the discovered client, the SDK configures it for streaming automatically. It can be installed together with the SDK:

```bash
composer require "anthropic-ai/sdk" "guzzlehttp/guzzle:^7"
```

The alternative is supplying a streaming-capable PSR-18 client through the `streamingTransporter` request option.